Checkly MCP, Checkly's official MCP (Model Context Protocol) server, offers two tools for root cause analysis: `get-root-cause-analysis` and `get-error-group-root-cause-analyses`. The first name is singular, and the second is plural and refers to an error group. The server's Claude marketplace listing counts "Rocky root cause analysis" among the things that can be inspected, and it gives an agent's need for root cause analyses as one reason to use the server.